The old-versus-new grade comparison is a check made after fixing an eval's grader in the middle of hill-climbing a Claude-powered app. It happens before the old grades are overwritten and asks two questions: how many cases moved, and did the ranking of variants (the versions tried in each round) change? If the previous best variant is still the best and its lead over baseline, the starting version, has held, the loop can keep going.